# Usage snapshots in Claude Managed Agents sessions

A session in Claude Managed Agents (a beta API) reports its consumption through the `session.usage` event, whose object type is `BetaManagedAgentsSessionUsageEvent`. The event is a periodic snapshot of the session's cumulative usage and tracked list cost, and it appears among the events returned by `GET /v1/sessions/{session_id}/events`. Besides its `id`, each snapshot has a `processed_at` timestamp for the moment it was taken, a `usage` object, and an optional `budget`. The `budget` is the one configured at snapshot time, and it is null for a session without a budget.

Every field inside `usage` is optional and cumulative:

- `input_tokens` and `output_tokens` total the tokens consumed and generated across all turns.
- `cache_read_input_tokens` counts tokens read from the prompt cache.
- `cache_creation` covers tokens used to create prompt cache entries, broken down by cache TTL.
- `server_tool_use` records tool usage that the server executed.
- `list_cost`, a `BetaMonetaryAmount`, is the cost of all turns so far, priced at public list rates.
- `active_seconds` is the time during which at least one thread of the session was in running status.

The last field deserves care, because it is the duration on which the session's runtime cost is priced. Concurrent threads do not add up: overlapping activity counts once. If one thread runs from second 0 to second 60 and another from second 30 to second 90, the session has 90 active seconds, not 120.

Since the figures are running totals, adding several snapshots together counts the same tokens repeatedly. The most recent snapshot already includes what the earlier ones reported.